**Deleting a memory store fails with our own key. Bug?**

*Managed Agents cloud sandbox, `limited` networking. Key belongs to the org running the session. Delete still rejected.*

This is expected behavior. The Claude API restrictions on limited sandboxes in Managed Agents (beta) depend on what a call does as well as who owns its key, and some calls are rejected with a key from any organization. Deleting a memory store is one of those:

| Call from the sandbox | Session's organization key | Another organization's key |
| --- | --- | --- |
| Delete a memory store | Fails | Fails |

Since both columns fail, trying a different key won't resolve it. Make the delete call from outside the sandbox. Memory stores mounted in the sandbox keep working, because the restriction covers only Claude API calls.